After a sabbatical, a chemistry professor named Tobias looks for the separate desktop research app he relied on last year. He has months of analyses in it and wonders whether he must rebuild them.

The standalone Claude Science desktop app has closed. Claude Science, which adds scientific research tools to Claude, has moved into Claude itself and is now something a person turns on there. It is in beta and needs a Pro, Max, Ultra, Team or Enterprise plan.

Because Tobias used the app before, he can add his work to Claude by going to claude.ai/move-claude-science. There is also a migration FAQ for former app users. To keep doing research on his Max plan, he visits claude.ai/science, selects **Turn on Claude Science**, and follows the steps. He can then use it in chat on the web, desktop and mobile.